A site reliability engineer likes to see every command that changes his machine. He wants Claude Code to reach his workspace's agents through a local process, and he wants to configure it without the guided walkthrough.

The TypeScript MCP server for Claude Managed Agents can be set up by hand for its stdio path. From `managed-agents/mcp-server-typescript` in anthropics/claude-quickstarts, after `bun install`, he runs:

```bash
ant auth login            # or put ANTHROPIC_API_KEY in .env (cp .env.example .env)
printf 'CLAUDE_ENVIRONMENT_ID=%s\n' \
  "$(ant beta:environments create --transform id --raw-output < environment.yaml)" >> .env
claude mcp add managed-agents -- bun --env-file="$PWD/.env" run "$PWD/src/server.ts"
```

The first command authenticates. The second creates the environment that sessions boot from, using `environment.yaml`, and appends its ID to `.env` as `CLAUDE_ENVIRONMENT_ID`. The third registers the server under the name `managed-agents`, running the stdio entrypoint `src/server.ts` with Bun and loading that `.env` file.